# The spending controls on Claude Code Review, compared

Claude Code Review is paid through usage credits, and controls at two levels can halt its reviews.

| Control | Scope | Where it is managed | Reset |
| :- | :- | :- | :- |
| Code Review spend limit | Whole organization | claude.ai/admin-settings/usage | Start of the next billing period |
| Repository limit | One repository | **Organization settings > Claude Ship** | First of each month (UTC) |

**Organization level.** Two more budgets live at claude.ai/admin-settings/usage: the overall monthly spend limit for usage credits, which can be raised there, and the usage credits balance, to which credits can be added there. Reviews are skipped when either of these or the Code Review limit is exhausted, or when less remains than one review is expected to cost. Developers learn of it through a comment on the pull request. Raising the Code Review limit lets reviews resume ahead of the reset.

**Repository level.** An Owner sets these limits in US dollars at list price, before discounts. Code Review and PR Steward, which can push fixes to pull requests, are capped separately, and either or both may have a limit. A repository limit doesn't replace the organization's controls.

**The default.** One amount in the **Monthly spend limit per repository** row, under the **Repositories** table, covers all repositories, and each receives the whole amount. A repository's own limit overrides it. Clearing that field and clicking **Save** removes the override, and the default takes over if one is set.